To give Claude Code quality control abilities for single-cell RNA-seq data, a skill's `SKILL.md` file has to be placed in its own folder under `~/.claude/skills/` on your own computer. The target location is:

```
~/.claude/skills/single-cell-rna-qc/SKILL.md
```

You get this layout by downloading the ZIP file for the single-cell-rna-qc skill and extracting it into a newly created folder called `single-cell-rna-qc` within `~/.claude/skills/`.